**Q: If a contract review turns up a renewal clause for a vendor we already track, renewal-tracker just overwrites the old entry, right?**

No. In the commercial-legal plugin of Anthropic's claude-for-legal repository, this case falls under Mode 1 of the renewal-tracker skill. When the saas-msa-review or vendor-agreement-review skill finds a renewal clause, it hands a record to renewal-tracker, which instructs Claude to append that record to the renewal register, the file that lists tracked contracts and their deadlines. When the counterparty already has an entry, Claude is told to ask you first whether the new record is a replacement, meaning a renewed agreement, or an additional agreement with the same counterparty.